A freelance translator finished a job months ago, and the client now seems unsure when the agreement was signed. The translator wants to know what record travels with a finished document and whether someone else can check it.

If the agreement was completed through RIA Sign, the plugin for sending documents from Claude for signature via WhatsApp, it has a certificate page. Each completed document gets one, and the page carries four things: an audit trail, an RFC 3161 timestamp, a server signature, and a public verification link. The timestamp addresses the client's question about timing, and the public link gives the client something to open for verification. To retrieve the finished file, the translator can download the signed PDF from Claude, a task for which the plugin lists the tool `download_signed_pdf`.